`Dictation stopped: no speech recognized for 60 seconds`, `Dictation stopped at its 10-minute limit`, and `Dictation stopped: this panel was hidden` are messages from the Claude Code VS Code extension. Each says that the extension ended your voice dictation recording. Whatever words were recognized up to that point remain in the prompt box and are not sent. Click the microphone button again to dictate more.